Transaction selection opens the precedent transactions process (valuing a company from past M&A deal prices) in the initiating-coverage skill's valuation reference, part of Anthropic's equity-research plugin in the anthropics/financial-services repository. Qualifying deals are in the same or a similar industry, involve companies within 0.5x to 2x the target's size, and share similar business characteristics. Deals from the last 3-5 years are preferred, and they should be announced and closed, with withdrawn deals avoided. The reference asks for a minimum of 5-10 transactions and weights more recent deals higher.